Hannah, a cloud administrator at a freight broker, reaches Claude through her company's AWS credentials. A colleague sent her a command for reviving a paused agent, but it points at `api.anthropic.com` and expects an Anthropic API key.

On Claude Platform on AWS, the beta Unpause Deployment endpoint for Managed Agents has a regional AWS host, and requests are signed with AWS SigV4. A deployment is a configured instance of an agent, identified here by `$DEPLOYMENT_ID`:

```bash
curl https://aws-external-anthropic.$AWS_REGION.api.aws/v1/deployments/$DEPLOYMENT_ID/unpause \
    -X POST \
    -H 'anthropic-version: 2026-10-21' \
    -H 'anthropic-beta: managed-agents-2026-04-01' \
    --aws-sigv4 "aws:amz:$AWS_REGION:aws-external-anthropic" \
    --user "$AWS_ACCESS_KEY_ID:$AWS_SECRET_ACCESS_KEY" \
    -H "x-amz-security-token: $AWS_SESSION_TOKEN" \
    -H "anthropic-workspace-id: $ANTHROPIC_AWS_WORKSPACE_ID"
```

The region appears twice, in the host and in the signing string. The access key pair goes in `--user`, the session token in `x-amz-security-token`, and the workspace ID in the `anthropic-workspace-id` header.